# Briefing: Changes the Local User Did Not Make in the Zoom Video SDK for Web

Some changes in a session come from outside the local user's control. The Zoom Video SDK for Web exposes several of them through events, which are listed in the events reference of the partner-built Zoom plugin in Anthropic's knowledge-work-plugins repository.

**Muting and unmuting.** Local audio state is reported by `current-audio-change`. The `action` field takes four values: `join` for joining computer or phone audio, `leave`, `muted` and `unmuted`. Two fields are optional, namely `type` (`'computer'` or `'phone'`) and `source` (typed as `MutedSource` or `LeaveAudioSource`). The `source` value separates the user's choices from the host's:

| `source` | Cause |
|---|---|
| `active` | The user acted |
| `passive(mute all)` | The host muted everyone |
| `passive(mute one)` | The host muted the local user |
| `passive` | The host unmuted the local user |

**Requests to unmute.** A host can also ask the local user to unmute, which fires `host-ask-unmute-audio`. The payload's `reason` is one of three strings: `'Unmute'`, `'Spotlight'` or `'Allow to talk'`.

**The spotlight list.** The word spotlight also appears among the video events. Whenever the spotlight list changes, `video-spotlight-change` fires with a payload field named `spotlightList`. That field is an array, and every object in it contains a `userId`.

**Forced end of a screen share.** If the local user is made to stop sharing, `passively-stop-share` fires. The payload itself is the reason, a value of type `PassiveStopShareReason`. Two examples are `'PrivilegeChange'` and `'AnotherShareStarted'`, and other reasons exist.

```typescript
client.on('passively-stop-share', (payload: PassiveStopShareReason) => {});
```